**How your server knows who is asking**

Before issuing an access token to Claude, an authorization server has to learn which organization and which agent are behind the request. An agent here means Claude's identity in a single Slack channel. The decision to grant or refuse stays with your server. Both pieces of information arrive in the identity token that Claude Tag sends through an authorization server connection, a token built on the draft specification called Workload Authorization Grant.